The STS pair `sts:GetWebIdentityToken` and `sts:TagGetWebIdentityToken` is required of the IAM principal that sets up Enterprise Frontier Safeguards, in beta on Claude Platform on AWS. These are AWS STS actions, separate from the `aws-external-anthropic` actions for storage, workspace policy and compliance. Whether you must add them depends on your policy: `AnthropicFullAccess` contains both, whereas a policy of your own has to grant each one.